**`validation.status` and `validation.error`**

`validation.status` and `validation.error` report the outcome of validating an external key, the Claude Platform Admin API's record of a customer-managed encryption key (CMEK). A `status` of `success` with a null `error` means that the key passed. A `status` of `failure` arrives with the reason in `error`. In the Python SDK, both are attributes of the object returned by `validate`:

```python
client = anthropic.Anthropic()

validation = client.organization.external_keys.validate("ekey_<id>")

print(f"status: {validation.status}")
print(f"error: {validation.error}")
```